**Q: Freezing environments during a change window (Claude Platform on AWS). What's the complete deny list so nothing under `/v1/environments` gets written?**

Five IAM actions:

```text
aws-external-anthropic:CreateEnvironment
aws-external-anthropic:UpdateEnvironment
aws-external-anthropic:ArchiveEnvironment
aws-external-anthropic:DeleteEnvironment
aws-external-anthropic:ProcessEnvironmentWork
```

Wildcard shortcuts leave two gaps. First, a deny on `aws-external-anthropic:Delete*` has no effect on `ArchiveEnvironment`, so environments can still be archived. Second, `ProcessEnvironmentWork`, the action that self-hosted sandbox workers use to poll, acknowledge, heartbeat, stop, and post results on work items, starts with a verb that none of `Create*`, `Update*`, `Delete*`, or `Archive*` matches. Even a policy that denies all four patterns leaves those work-item routes open until the action is denied as well.